**single-cell-rna-qc example: thresholds by cell subset**

The single-cell-rna-qc skill in Anthropic's Bio-Research plugin (anthropics/knowledge-work-plugins) shows how to apply different thresholds to subsets, assuming `cell_type` metadata exists in `adata.obs`. Since neurons tolerate a higher mitochondrial percentage, they get a `pct_counts_mt` cutoff of 15, and other cells get a stricter 8.

```python
calculate_qc_metrics(adata, inplace=True)
neurons = adata.obs['cell_type'] == 'neuron'
other_cells = ~neurons
neuron_qc = apply_hard_threshold(adata[neurons], 'pct_counts_mt', 15, operator='>')
other_qc = apply_hard_threshold(adata[other_cells], 'pct_counts_mt', 8, operator='>')
```